**The laptop filled up halfway through**

Partway through copying his Claude for Government Web conversations to his laptop, a cartographer named Emeka sees Claude Desktop stop with "Not enough disk space to finish the import." He wonders whether a second attempt will leave him with two copies of the chats that made it across.

In Claude Desktop connected to Claude for Government, this message means that the disk filled up during the import. Emeka should free up disk space and then run the import again. Conversations that already arrived are skipped on the second run, so he doesn't need to delete them first. For the import from the web app, he should plan for 10 GB of free disk space before he begins.